**NumbersGame MCP Square: what the plugin is and who it serves**

NumbersGame MCP Square, which its description also calls Numbers Game – Square, is a plugin listed in the Claude marketplace for accounting firms. It has two jobs. The first is bookkeeping: from Claude, a firm books each client's Square point-of-sale activity into that client's own books, kept in either QuickBooks Online or Xero. The second is managing the client's Square invoices and subscriptions.

The design assumes a firm with many clients. A single Numbers Game login covers every client that the firm connects. Within that shared login, each Square location is kept separate.

Two things must be in place before the plugin can be used. The firm needs a Numbers Game account with the Square connector switched on, and it needs a Square account connected to a company.

The marketplace listing also describes what happens to client data. According to the listing, Numbers Game does not store Square customers, orders or payments. Those records are read at the moment the user asks for them and are passed to Claude. Numbers Game says it keeps only two things: the firm's setup and a record of what was booked. The booking record has a stated purpose, which is that nothing gets booked twice.